**Q: I want every session from my deployment to start with a screenshot. Do I have to base64-encode it?**

No, base64 is one of three choices. In the Claude API's Managed Agents beta, an `image` block in a `user.message` initial event of `POST /v1/deployments` takes a `source` of one of these types:

- `base64`, with `data` and a `media_type` such as "image/png", "image/jpeg", "image/gif" or "image/webp"
- `url`, with the `url` of the image to fetch
- `file`, with the `file_id` of a previously uploaded file

An image referenced by URL looks like this:

```json
{
  "type": "image",
  "source": { "type": "url", "url": "https://example.com/screenshot.png" }
}
```